Someone who has Kolena Agents and wants to feed them documents from inside a conversation can do so with a listing in the Claude plugin marketplace. Three steps are covered: running the documents through the Agents, following the processing, and reading the results. Access rests on the person's own Kolena sign-in and the permissions that come with it. The plugin that provides this is called Kolena.